Fourteen tools come with a Claude marketplace plugin for analyzing Meta ad creative and competitor ad libraries. Twelve of the names begin with `get_`: `get_auth_context`, `get_brand_by_domain`, `get_creative_insights`, `get_creative_summary`, `get_creative_transcript`, `get_demographic_breakdown`, `get_glossary_values`, `get_inspo_brand_context`, `get_inspo_creatives`, `get_reports`, `get_workspace_brand` and `get_workspace_competitors`. The remaining two are `search_brands` and `submit_feedback`. Together they make up the tool set of the Motion Creative Analytics plugin, which connects Claude to a user's Meta ad data.